**I'm an Owner in our Claude organization, so I can install the Claude GitHub App for Code Review myself, can't I?**

Only if you also own the GitHub organization. Being an Owner on the Claude side lets you turn Code Review on and change its settings, but installing the Claude GitHub App and linking it to your Claude organization takes an Owner of the GitHub organization. These are separate kinds of access, and they may be held by different people. If your GitHub organization's owner is a colleague, ask them to install the app and link it to your Claude organization before you begin the Code Review setup in Organization settings > Claude Ship.